**Four mistaken beliefs about async tools on the Claude Messages API**

An async tool call is one that the application first answers with a `tool_result` marked `status: "running"` and later answers again with a late result, which carries the outcome. The feature needs no beta header of its own. The beliefs below come up when agents, such as one on `claude-opus-5-6`, also use server tools, the MCP connector, or programmatic tool calling (custom tool calls made by Claude's code).

**"Any slow call in the request can be made async."** Async handling is limited to direct calls to custom tools. Server tool calls, MCP connector calls, and calls from Claude's code can share the request, with limits, but none of them can be async.

**"Every `tool_use` block is a direct call."** Check the block's `caller` field. When it names code execution, Claude's code issued the call. A running result isn't an option there: the call needs a final result, and the code waits only about 4 minutes for it.

**"A finished result should always go out with the very next request."** One exception is a response that has `stop_reason` `pause_turn` and a server tool or MCP connector call still without a result. Send that response back with no `user` message behind it. Keep the late result until the next response that isn't paused, and send it after that one.

**"The API would reject a late result sent at the wrong time."** During a pause it doesn't. A late result sent with the paused response is accepted, so no error appears in your logs. The harm shows in the conversation: Claude (`claude-opus-5-6` in this example) might take the result for text inside the other tool's output, tell the user, and wait.